A home-renovation marketplace keeps its quote assistant and its design assistant in different workspaces. The design team's lead asks to read what was said in flagged exchanges, "just for our product."

The IAM permission that opens that content on Claude Models on Google Cloud (Anthropic managed) is `complianceReviewItems.get`. It authorizes `GET /v1/compliance/review/items/{id}` in the Safety Cases API and lets the holder read the prompts and responses of flagged messages. Its reach is wider than the request: it applies to every workspace in the organization, so the lead could also read flagged messages from the quote assistant. Among the predefined roles it comes only with `roles/claude.admin`.

Google Cloud records these reads in Data Access logs. Those logs are off by default, so the reads are not recorded there until someone turns them on.